The Gmail inbox traps guide in Anthropic's Small Business plugin describes the machine mail in an inbox as two layers. Layer one is storefront and processor mail: order placed, payment received, payout sent, refund issued. Layer two is the noise that remains once layer one is filtered out: SaaS onboarding drips, product newsletters, ad-credit promotions, sign-in notifications and one-time password mail. The guide warns that excluding the obvious storefront sender is not enough.